# How to set a Claude Code environment variable on Windows

Claude Code reads environment variables from the shell when it starts. The assignment therefore has to come before you run `claude`, and a later change to a shell variable takes effect only at the next launch. The steps below use `API_TIMEOUT_MS` as the example and cover both PowerShell and CMD, whose syntax differs.

## In PowerShell

1. Assign the value.
2. Print it. A successful assignment produces no output, so printing the variable in the same shell is how you confirm it.
3. Launch Claude Code.

```powershell
$env:API_TIMEOUT_MS = "1200000"
echo $env:API_TIMEOUT_MS
claude
```

To have the value in every session, store it for your user and then open a new terminal:

```powershell
[Environment]::SetEnvironmentVariable("API_TIMEOUT_MS", "1200000", "User")
```

## In CMD

The same three steps apply, with `set` for the assignment and percent signs around the name when printing:

```batch
set API_TIMEOUT_MS=1200000
echo %API_TIMEOUT_MS%
claude
```

CMD's command for every session is `setx`, again followed by opening a new terminal:

```batch
setx API_TIMEOUT_MS "1200000"
```

## If the value doesn't seem to apply

Start with the `echo` command that matches your shell, run in the shell where you launch `claude`. PowerShell uses `echo $env:API_TIMEOUT_MS`, CMD uses `echo %API_TIMEOUT_MS%`, and WSL uses the macOS and Linux form, `echo $API_TIMEOUT_MS`. If you used `setx` or `SetEnvironmentVariable`, make sure you opened a new terminal afterward. If Claude Code was already running when you changed the variable, exit and run `claude` again so that it reads the new value at startup.